**Handoff note for the next owner of our Managed Agents worker**

You are taking over a TypeScript service that runs custom tools (tools our code executes) for Claude Managed Agents sessions through `client.beta.sessions`. Four things are worth knowing before your first change.

*Why it uses the reference loop.* Anthropic's reference custom tool loop is the starting point for a client that real users depend on when either of two things is true: a tool call can need approval, or a tool call can take over 325 seconds. One condition is enough. We meet both, since `publish_site` waits for an editor and `rebuild_index` runs for about ten minutes.

*The SDK floor.* Keep `@anthropic-ai/sdk` at 1.19.0 or later. Permission policies on custom tools first shipped in 1.19.0, and the loop needs them. If you copy this worker into an older repository, check the installed version first.

*The order at startup.* We send the `user.message` and only then start the loop. The loop begins by reading the session's history, and if the last turn it finds there is already over, it ends immediately. Swap the two steps on a session with a finished turn and the worker exits without waiting for the new message. The simpler streaming loop uses a different rule, opening the stream before the message goes out, so don't carry that habit over.

*Adding a tool.* Any tool that was still running when the process died is run again once the loop restarts. A deploy that kills the worker halfway through `rebuild_index` therefore leads to a second rebuild. Ours overwrites the index, so the repeat is harmless. Before you merge a new tool, work out what happens when it runs twice with the same input, and change the tool if the second run would do damage.